A data analyst built her plant's joined workbook and is surprised that a defect investigation also asks for two original CSV files. She wonders whether the workbook is being ignored.

It is not. The root-cause-capa skill in the Claude for Manufacturing plugin deliberately reads two inputs raw rather than from the consolidated dataset, the single dataset joined from the plant's systems and exports. The first is the historian export of sensor and process history, read raw because no workbook tab carries a high-frequency sensor trace. The second is the inspection export, read raw because a computed control chart needs the measurement as the gage wrote it, not as it was normalized.

On identity, meaning which lot and which work order, the consolidated dataset still wins. The skill points to *What this dataset is authoritative for* in `../../shared/contracts/consolidated-dataset.md`.